# Reference: matching Managed Agents activity to a kind of OpenTelemetry tracing

Claude Platform offers two kinds of OpenTelemetry tracing. *SDK tracing* means spans that the Anthropic SDK emits inside your own processes. *API tracing* gives observability into the Claude API. For an application built on Managed Agents, the table shows which kind records each activity.

| Activity | Covered by | Language condition |
| --- | --- | --- |
| A request your code sends, such as an event for a session | SDK tracing | None stated |
| The session | API tracing | Not applicable |
| A model request made during the agent's work | API tracing | Not applicable |
| A tool that the API runs | API tracing | Not applicable |
| A tool that the session tool runner runs | SDK tracing | Python, TypeScript, Go |
| A tool that the environment worker runs in a self-hosted sandbox | SDK tracing | Python, TypeScript, Go |

**Reading the first rows.** Sending an event is a request from your code, so the SDK records it. What the agent then does in the session, including its model requests, belongs to API tracing.

**Reading the tool rows.** Tools appear three times because coverage follows whichever component executes them. The API's own executions fall under API tracing. The other two locations are SDK components: the session tool runner, and the environment worker, which runs tools when you host the sandbox yourself.

**Self-hosted sandbox setup.** To receive the worker's spans, set up SDK tracing in the process that runs the worker and allow network traffic from the sandbox to your observability platform or OpenTelemetry Collector. The worker groups its spans under one `anthropic.environment.work` span for each work item.